**An issue's life in Linear GraphQL mutations, in order**

The sequence below traces one hypothetical issue through the mutations listed in the linear-api skill's API reference (Linear plugin, anthropics/claude-tag-plugins). One rule from that reference applies throughout: mutations return `{ success, lastSyncId, <object> }`, and `success` should always be checked.

**Creation.** The issue begins with `issueCreate(input)`, whose `input` object must contain `teamId` and `title`. Optional fields such as `description`, `assigneeId`, `labelIds`, `parentId`, `estimate` and `dueDate` may go in as well. A group of issues can be made together with `issueBatchCreate(input: {issues: [...]})`.

**Refinement.** Later changes go through `issueUpdate(id, input)`, which takes any subset of the creation fields, or through `issueBatchUpdate(ids, input)` for several issues. A single label is toggled with `issueAddLabel(id, labelId)` or `issueRemoveLabel(id, labelId)`, and `issueSubscribe(id, userId)` and `issueUnsubscribe(id, userId)` manage subscriptions.

**Linking.** If the issue turns out to block another, `issueRelationCreate` records the link. Its `type` may be `blocks`, `duplicate`, `related` or `similar`.

```graphql
issueRelationCreate(input: { issueId: "<id>", relatedIssueId: "<id>", type: blocks }) {
  success lastSyncId
}
```

**Discussion.** Comments arrive through `commentCreate(input: {issueId, body, parentId})`, with a Markdown `body` and a `parentId` for threaded replies. `commentUpdate(id, input: {body})` revises a comment and `commentDelete(id)` deletes it.

**Removal.** Two routes are available at the end. `issueArchive(id)` archives the issue, and `issueUnarchive(id)` brings it back. `issueDelete(id)` performs a soft delete, sending the issue to trash.